**Q: Can someone give me an actual prompt for turning brand docs into a skill in Claude Cowork? I don't know how to phrase it.**

Put your brand files in one folder, give Claude access to it in the Claude desktop app, and select that folder in Cowork's chat bar. Then send:

```
Turn the brand docs in this folder into a shared skill called /on-brand. The skill should enforce our color tokens, typography, spacing, and voice rules on any content or UI it generates, and refuse off-brand patterns with a short reason.
```

The prompt does four jobs. It points at your docs as the authority, names a reusable skill as the output, lists which parts of the brand to cover, and defines what happens when something is off-brand.